**Q: The send succeeded, so a `user.interrupt` has to come back on the Claude Managed Agents stream sooner or later, correct? Our "Stopping…" banner depends on that.**

Acceptance doesn't guarantee an echo. If the session was paused at its budget when you sent the interrupt, the event is accepted but ignored, and it never appears on the stream in either queued or processed form. A banner that clears only on the echo would stay up indefinitely in that case.

Outside that situation, a `user.interrupt` shows up twice: first with `processed_at` as `null` while it waits behind earlier events, then with an ISO 8601 timestamp once processed. Give the banner a path for the budget-paused session that doesn't depend on seeing the interrupt come back.